# Troubleshooting: Claude Tag runs an unexpected model or refuses a switch

Claude Tag is Claude in Slack, and each scope (channel, workspace, or organization) has a **Model** setting. Begin with the footer of Claude's reply, which names the model that handled it.

**An old thread still shows the previous model.** After the setting changes, new sessions start on the new model, while a running thread switches only at the next message posted in it. A thread where someone already had Claude switch models does not follow the new setting.

**The channel default changed and no admin touched it.** Members can switch a thread's model by asking Claude. They can also ask Claude to make a model the channel default, which rewrites the channel's **Model** setting. Setting the scope's **Channel member edits** to **Block** prevents that.

**The footer names a model nobody selected (Enterprise).** The configured model may be turned off for the organization on the **Models** page. Claude then starts sessions on a fallback model that is still on and names it in the first reply's footer. It declines only when all fallbacks are off as well.

**Claude declines to switch.** On Enterprise, a model turned off organization-wide disappears from the Slack lists and Claude refuses switches to it. A second cause is the `availableModels` allowlist in Claude Code server-managed settings, which Claude Tag applies in only some Enterprise organizations. In those, channel sessions run as the provisioned agent identity without the server-managed settings, yet Claude may decline a model outside the allowlist. That check doesn't always run. One-to-one direct messages from a member whose linked Claude account is in the organization run on that member's account, which receives the allowlist.